**Decision Guide: Writing a Claude Approvals Policy**

Claude Approvals is a beta agent in Claude Ship, Anthropic's product for automating GitHub pull requests. It applies a policy that a team writes as a file in its own repo, and the team settles these choices in that file.

- **Which changes need a person?** Routine changes can be approved by Claude where the policy allows it. Riskier ones can wait for named people, and the policy can require a person on sensitive code.
- **How many people?** The number is set for each kind of change.
- **Whose approval counts?** The file says whether Claude's approval counts, and the team also chooses whether the author does.
- **Are file paths enough?** If they are not, the team can define classifiers to go further. Classifiers are billed on the tokens they use.
- **Should the policy use Claude's review?** If so, it triggers a billed run of Code Review, the Claude Ship agent that looks for bugs.

Claude Approvals itself has no base charge. Claude Ship as a whole is usage-based, and admins can cap spending on Code Review and on PR Steward, the agent that works on fixes. Anthropic suggests a pilot on a few repos with the caps already in place.

The last decision is when to enforce. Anthropic recommends beginning in observe mode, where Claude Approvals posts its decision but grants no approval. Code Reviews triggered by the policy are billed in this mode as well. Once the posted decisions match the team's reviewers, the team enforces the policy, requires the check in GitHub and adds more repos.